`event_deltas[]` is the query parameter that turns on live previews, meaning incremental events sent during generation, for a Claude Managed Agents event stream. It applies per stream connection and is repeated once for each event type to preview. Two values are accepted: `agent.message` and `agent.thinking`. The request fails with a 400 if it contains any other value or more than 100 values.

```
GET /v1/sessions/{id}/events/stream?event_deltas[]=agent.message&event_deltas[]=agent.thinking
```